Organizations that point Claude Desktop at Amazon Bedrock or Vertex AI through a base URL on Amazon's or Google's own host, such as a VPC endpoint, got a new default on 2026-12-22. Release v19.56994.1, which also covered 19.56994.0, turned on tool search and the other experimental betas of Claude Code for these deployments. The condition was that the administrator had left the managed setting `toolSearchEnabled` unset.